**Q: Doesn't the beta header unlock any computer use tool version I ask for? That's how I thought it worked.**

It doesn't. The model has to accept the computer use tool version you send. If it doesn't, the request fails with a 400 error even when that version's beta header is included.

Claude Opus 5.5 on the Claude API is an example. A request to it with the `computer_20251124` tool gets an `invalid_request_error` whose message starts with:

```text
'claude-opus-5-5' does not support tool types: computer_20251124.
```

Changing headers won't clear this. Send a tool version that your model accepts; the error message lists the accepted types after the words `Did you mean one of`.